Kenji coordinates a research team at a consultancy. One ready-made add-on that his team uses with Claude comes close to their process but misses a few house habits. For another workflow, he has found nothing ready-made at all. He wonders whether he has to accept what exists.

These add-ons are plugins, which Claude Cowork uses for research, documents, and browser tasks. Plugins in Claude can be customized, and they can also be built from scratch. Kenji's two problems map onto those two routes. For the plugin that nearly fits, he customizes it, and the 6-minute tutorial "How to customize plugins in Claude" covers that. For the workflow with no match, he builds his own, following the 15-minute tutorial "How to build a plugin from scratch in Claude."